**Plan review: an EFS rollout drafted with Claude Platform terms, corrected for Amazon Bedrock**

An engineer at a company that serves Claude to its own end customers through Amazon Bedrock drafted a rollout plan for Enterprise Frontier Safeguards (EFS). EFS keeps retained prompts and responses in storage that the customer controls. The reviewer's comments follow each draft line.

> "Follow Anthropic's general EFS pages as written."

Those pages have Claude Platform in mind. They remain useful on Bedrock, with substitutions in four areas: workspaces, storage setup, how Safety Cases (reports of possible misuse) are delivered, and how new ones are announced.

> "Give each EFS end customer a workspace with EFS on."

Replace "workspace" with "Bedrock project". Each EFS end customer has their own project in our AWS account, linked to the user profile that identifies them to Anthropic. EFS is on for each project and off for the account. Enrollment looks like this:

```bash
aws bedrock put-trusted-access-program-project-enrollment \
  --program-identifier anthropic-efs \
  --project-identifier "$PROJECT_ID" \
  --opt-in enabled \
  --region us-east-1
```

> "Route everyone else to a workspace without EFS."

On Bedrock, that instruction translates to sending their requests without a project.

> "Set up storage with the Claude Platform steps."

Storage setup goes through AWS instead. The key's ARN, the bucket's ARN and the bucket owner's account ID are saved on each project with `aws bedrock put-project-data-retention-storage`. A `ConflictException` from that command means Anthropic's approval hasn't reached AWS yet, so the plan should allow a retry after a few minutes.